A bookkeeper helping to check a demo shop's totals has several doubts: how to treat half a cent, whether tax comes before or after a discount, and how far refunds may go. For tinyshop, the sample shop service in Anthropic's claude-cookbooks repository, the money rules in `RULES.md` settle each one.

Amounts are whole cents, and a fraction of a cent rounds half up (rule 7). Tax is charged once, on the goods after discounts (rule 11). The refunds on an order never add up to more than was captured for it (rule 12), so he should sum all of an order's refunds rather than judge each alone.

Coupons fall under rule 9. A customer uses a coupon at most once, whatever the letter case, so retyping the code in capitals earns no second use. An expired coupon is refused.